The authorization endpoint of Claude Platform OAuth (beta), `https://auth.claude.com/oauth/authorize`, is the approval page, and it takes only `client_id` and `request_uri`:

```
https://auth.claude.com/oauth/authorize?client_id=YOUR_CLIENT_ID&request_uri=VALUE_FROM_PAR
```

The app gets `request_uri` one step earlier. Its call to the pushed authorization request (PAR) endpoint returns HTTP 201 with `request_uri` and `expires_in`, after which the app sends the person's browser to the URL above with no additional parameters.